Getting a merchant's daily digest without anyone at the controls takes a single agent turn in Anthropic's commerce-agents repository. The question put to the agent is what needs attention today, and the merchant it examines is the retail example's mock merchant. Although the files sit under `merchant-agent/managed-agents/`, the turn is executed by a `MerchantAgent` on the Messages API runtime, named `merchant_agent_runtime`. The script that does this headless run is `run_morning_digest.py`, in the `merchant-agent/managed-agents/scheduled-digest/` directory.